**Market Researcher plugin: it's just one component, right?**

No, there are six. The Market Researcher plugin in the Claude marketplace lists competitive-analysis, comps-analysis, idea-generation, pptx-author, sector-overview and market-researcher under "What's included." The mix-up is understandable, since the last of these shares the plugin's name. Each one has its own job: competitive-analysis is a framework for competitive landscape decks, comps-analysis builds comparable company analyses in spreadsheet format, and idea-generation screens stocks for investment ideas. The pptx-author component writes a PowerPoint file to disk, sector-overview creates industry and sector landscape reports, and market-researcher produces sector or thematic research packaged as a research note.